**When has the old sandbox pod actually stopped?**

Until `kubectl delete pod` returns, the old pod of a self-hosted Claude Managed Agents sandbox on Kubernetes can still be running, even though `deleted` has appeared. A replacement pod may also start. Should the command hang at that point, interrupt it with Ctrl+C, which doesn't cancel the delete, and pick up the `Terminating`-pod procedure at the step that ends the pod's processes. Use `${POD:-$SANDBOX}`, from the variables holding the pod and sandbox names, as the pod's name. The flag to avoid is `--force`, which makes the pod invisible while leaving it unstopped.